**Leftover dependencies after uninstalling a Claude Code plugin**

After you uninstall a marketplace plugin from Claude Code, you may notice other plugins that you never installed by name. Claude Code added them automatically as declared dependencies of the plugin you removed, and an uninstall leaves them in place. They remain installed until you go to your shell and run `claude plugin prune`.